**Q: Public repo, listed bot, check failed within minutes. Our CI workflow uses `pull_request_target`. Why no automatic PR Steward start?**

That event is a likely reason. In a public repository on github.com, Claude Code's PR Steward doesn't start by itself on a bot's pull request when someone without write access may have started the failed check's run, or when it couldn't read where the run came from. Examples include:

- The workflow runs on the `pull_request_target` event.
- The workflow runs on the `workflow_run` event.
- `github-actions[bot]` started the run.

Your setup matches the first example. To start PR Steward, comment `@claude steward` on the pull request, as a new top-level comment from an account with write access.